# Worked example: one question, three insurance claims, one shared cache

An adjuster agent on the Claude API asks the same question about three claims. Each request needs `MANUAL`, a long fixed system prompt holding the underwriting manual, and `intake_packet(cid)`, about 1.1K tokens of context for one claim. Prompt caching can reuse a prefix only while it stays identical up to the breakpoint: any changed byte above that point, whether a timestamp or a new set of tools, triggers a new cache write.

In Anthropic's Python SDK an explicit breakpoint goes on the system prompt by passing `system` as a list of text blocks and adding a `cache_control` marker to one of them. The question is what precedes the marker.

**Attempt 1, variable content first:**

```python
system=[{
    "type": "text",
    "text": intake_packet(cid) + "\n\n" + MANUAL,
    "cache_control": {"type": "ephemeral"},
}]
```

The packet differs per claim, so the system block diverges at its first bytes. All three requests write the cache and none reads it.

**Attempt 2, stable content first:**

```python
system=[
    {"type": "text", "text": MANUAL, "cache_control": {"type": "ephemeral"}},
    {"type": "text", "text": intake_packet(cid)},
]
```

Now the packet is an uncached suffix below the breakpoint.

The Claude Cookbook's cost optimization guide (August 9, 2026) recorded these results:

| Ordering | Cache reads, claims 1 / 2 / 3 | Total |
|---|---|---|
| Variable first | 0 / 0 / 0 | $0.2784 |
| Stable first | 0 / 12,965 / 12,965 | $0.1273 |

Stable-first came out 54% cheaper, since the manual was written on the first claim and read on the other two. The figures are from a single run and will vary.

Inside a multi-turn conversation the same rule applies in another form: dynamic content belongs in the newest user turn, and earlier turns stay exactly as they were sent.